# Async tools in the Claude API

An agent with a tool that takes 5 minutes goes silent each time Claude calls that tool. Async tools in the Claude API remove the silence: the application answers the slow call right away and delivers the real output when it's ready. The feature is meant for custom tools that take minutes. It needs a model that supports async tools and a tool loop that you run yourself. Requests sent through an SDK or the CLI need the latest version.

Three pieces work together. The first is the running result, a `tool_result` that is sent as the call's first result and makes the call async:

```json
{
  "type": "tool_result",
  "tool_use_id": "toolu_01",
  "content": "Started job 12. The tests are still running.",
  "status": "running"
}
```

The second is the late result, a later `tool_result` for the same call that carries the work's output.

The third is the wait tool, which lets Claude wait for that output. Without it, Claude could only check on the work repeatedly or end its turn with nothing to say. It is declared in `tools`:

```json
{ "type": "wait_20261101", "name": "wait", "max_wait_seconds": 600 }
```

Claude is told the value of `max_wait_seconds`, but enforcing it is the application's job.

A call to the wait tool looks like a call to any tool that the application runs. The response stops with a `stop_reason` of `tool_use` and contains a block like this:

```json
{ "type": "tool_use", "id": "toolu_02", "name": "wait", "input": { "timeout_seconds": 120 } }
```

The application replies in the next `user` message with an ordinary `tool_result` for `toolu_02`, and any late results travel in that same message. A running result is not allowed as the answer to a wait call.